**Code review: a Ruby script that calls the Claude Messages API**

The pull request adds `quickstart.rb`, a first integration written with the Anthropic Ruby SDK. Here is the submitted file:

```ruby
require "anthropic"

client = Anthropic::Client.new

message = client.messages.create(
  model: Anthropic::Model::CLAUDE_OPUS_5_6,
  max_tokens: 1000,
  messages: [
    {role: "user", content: "Suggest search terms for solar energy news."}
  ]
)

message.content.each do |block|
  puts block.text
end
```

**Dependency setup: approved.** The author ran `bundle init` and then `bundle add anthropic`. The gem is named `anthropic`, and `require "anthropic"` loads it under the same name.

**Request: approved.** `Anthropic::Client.new` creates the client, and `client.messages.create` receives the model constant `Anthropic::Model::CLAUDE_OPUS_5_6`, a snake_case `max_tokens` of 1000, and an array of messages. Each message is a hash with `role` and `content`.

**Output loop: change requested.** `message.content` is a collection of content blocks, and the submitted loop calls `text` on every block without checking what kind it is. The pattern to follow filters by class and prints only text blocks:

```ruby
message.content.each do |block|
  puts block.text if block.is_a?(Anthropic::Models::TextBlock)
end
```

When making this edit, watch the two namespaces, because they differ by one letter. The model constant sits under the singular `Anthropic::Model`, while the block class sits under the plural `Anthropic::Models`.

**Run instructions: small addition requested.** The project's readme doesn't say how to start the script. Since the gem was added through Bundler, please document this command:

```bash
bundle exec ruby quickstart.rb
```